**`auth: { google: {} }` on a Claude apps gateway telemetry destination**

Setting `auth` to `{ google: {} }` on a `telemetry.forward_to` destination in `gateway.yaml` makes the Claude apps gateway authenticate its telemetry exports with Google Cloud credentials. The destination's `url` is Google's OTLP host, `https://telemetry.googleapis.com`. The gateway server needs Claude Code v2.1.284 or later and Application Default Credentials, and the account behind those credentials needs the roles that Google's Telemetry API requires, such as `roles/telemetry.writer`. The labels `cloud.region`, `service.instance.id`, and `gcp.project_id` also go under `telemetry.resource_attributes`.

```yaml
telemetry:
  forward_to:
    - url: https://telemetry.googleapis.com
      auth: { google: {} }
```